Sprint planning at a moving company has a card reading "let Claude use our internal quote tools," and nobody can estimate it without knowing what must exist beforehand. The work is an MCP tunnel on Claude Platform (research preview), which connects a workspace to private Model Context Protocol (MCP) servers.

Five things come before deploying the tunnel stack:

1. **A deployment target:** a Kubernetes cluster, or a VM with Docker and Docker Compose.
2. **A tunnel:** created in the Claude Console or through the API. The Helm chart's setup hook can also create one during install.
3. **Authentication to the Tunnels API:** programmatic access (recommended) or manual credentials.
4. **At least one MCP server** running in the private network.
5. **Outbound connectivity:** 443 TCP to `api.anthropic.com`, 7844 TCP and UDP to the tunnel edge, and the proxy's path to the MCP servers.

The team splits the card into five.